A response parser written for Claude Opus 5 with thinking turned off may grab the first content block and treat it as the reply. Pointed at Claude Fable 5.2, that parser can land on a `thinking` block, because thinking can't be disabled there and those blocks precede the text. Any expression such as `content[0].text` is therefore worth searching for during a migration to `claude-fable-5-2`. The fix is to select each content block by its `type` and ignore its position in the array.